Which credential authenticates a call that manages workspaces or telemetry destinations when the organization runs on Claude Platform on AWS? It is not an Admin API key and not an OAuth token, since both are unusable on that platform. The caller signs the request with their own AWS credentials, and the request travels through Amazon's gateway, which carries Admin API (organization management) traffic for Claude Platform on AWS.